**`kubectl create` in my spawn hook sometimes says the Job already exists. Error or success?**

Success, provided the workload is named after `CLAUDE_RUNNER_ORDER_ID`. In Claude Code self-hosted environments (public beta on Team and Enterprise plans), the `spawn-runner` hook submits the workload for an on-demand runner. With the order ID in the name, an already-exists answer means the same request was redelivered. Accept that answer alone. Print anything else to stderr and exit 1, or call the hook's `permanent` function, which prints the reason and exits 2, when no retry can help. For a `job.yaml` containing only the workload:

```bash
if ! out=$(kubectl create -f job.yaml 2>&1); then
  case "$out" in
    *AlreadyExists*) ;;
    *) printf '%s\n' "${out:-kubectl create failed}" >&2; exit 1 ;;
  esac
fi
```

The printed message appears in the orchestrator's log.